Maintaining a provider directory, validating billing information, checking National Provider Identifiers (NPIs) in an EHR system and auditing provider enrollment data are tasks of healthcare administrators, healthcare IT developers and compliance officers. Recruiters, medical affairs teams, clinical research coordinators and health services researchers have related needs for US provider records. The Claude integration meant for all of these groups is the NPI Registry connector. A compliance officer can review the license numbers and states on a record with it, though only as the provider reported them; the state licensing board confirms whether a license is active.